AI Fluency for Scientists (beta), offered on Claude Academy, sets three learning outcomes. By the end, learners can get help analyzing sensitive data without sharing the data itself. They can ask for answers that are checkable because the code, assumptions and sources are shown. They can also hand off a whole workflow and then test whether the result deserves trust.